**Q: Where do I actually click to get the Claude API credits that come with my subscription?**

Start on claude.ai. Max and Ultra subscribers open **Settings > Billing**, while Team plans use **Organization settings > Billing**. Find the **API credits** section and pick the Claude Console organization that should get the credits. Completing the link is how you accept the program terms, published at https://www.anthropic.com/legal/credit-terms.

If there's no API credits section, note that it's hidden from subscribers who aren't eligible. Only Max, Ultra, and Team plans qualify, and new subscribers wait 7 days. Contact support if you believe you qualify and the credits still aren't shown.